Three weeks into an audit engagement, a senior accountant realizes that nobody attached the client's charge code to the team's Claude project. She adds it now and asks whether the past three weeks will show up under the code. One colleague has also been working in chats outside the project.

Neither will appear. Project tags in Claude Enterprise, which group spend by codes such as a charge code and were in beta as of November 6, 2026, don't tag earlier spend or work done outside a project. For that reason Anthropic advises setting tags before the work starts. On the next engagement, she should set the tag's value on the project first and have everyone do the client's work inside that project.